**Q: Users of my tutoring app can flip from "hints only" to "full solutions" mid-chat. My plan is to regenerate the system prompt on toggle. Good?**

Not on a Claude model with preserved thinking. On those models, rebuilding the system prompt partway through a conversation invalidates every thinking block that comes later in the history, and the Claude API can respond with a 400 error. Thinking blocks are the parts of an assistant turn that carry Claude's thinking, and they are meant to be passed back unchanged.

Leave the original system prompt as it is. When the student flips the toggle, deliver the new instruction through a mid-conversation system message. That changes Claude's instructions while the history stays append-only.